The policy-monitor skill in Anthropic's privacy-legal plugin (claude-for-legal repository) keeps working when a team gives no output folder path or has not yet saved its outputs anywhere. In that case it runs in direct-query mode, answering questions such as "we want to start doing X, does our policy cover it?" Its crawl sweep, which looks through saved outputs for drift from the written privacy policy, has nothing to scan until the team starts saving them.